**Arguments and return values of `NewBetaToolFromJSONSchema`**

`toolrunner.NewBetaToolFromJSONSchema` accepts, in order, the tool's name, its description and a handler function. It is part of the Claude Go SDK's tool runner, a beta helper that executes tools for Claude. No schema is passed in, since the SDK reflects on the handler's input struct to build one. Two values come back, the tool and an error.

```go
calculateSum, err := toolrunner.NewBetaToolFromJSONSchema(
	"calculate_sum",
	"Add two numbers together.",
	func(ctx context.Context, input CalculateSumInput) (anthropic.BetaToolResultBlockParamContentUnion, error) {
		return anthropic.BetaToolResultBlockParamContentUnion{
			OfText: &anthropic.BetaTextBlockParam{Text: fmt.Sprintf("%d", input.A+input.B)},
		}, nil
	},
)
```